**How Claude Code Sessions Changed in 2026**

Anthropic pulled aggregate data on how developers used Claude Code between March and September 2026. One measure barely moved: the number of prompts a developer sent per session held steady. What changed was how much work followed each prompt.

Over that period Claude worked 3.3x longer on each prompt and made more than 40% more model calls per prompt. Interruptions fell by 68%. A developer in September 2026 was therefore sending about as many instructions as in March, but letting each one run much further.

The way developers supplied information shifted as well. They became about twice as likely to have a tool server connected or to use a skill, and a third less likely to paste text into a prompt. Context, the material Claude reads with each request, grew accordingly: context per request rose 2.6x, and the ratio of input tokens to output tokens went from 189:1 to 324:1.

Anthropic read these figures as a single pattern. Developers were aiming a harder-working, better-informed Claude at bigger and more open-ended tasks. In sessions of that kind, Anthropic said, the economic impact of context engineering, meaning the choices about what context Claude is given, is compounded, because Claude reads more tokens. Anthropic drew two pieces of advice from this. Developers should make sure that all the context they provide is necessary, and they should make sure that as much of it as possible is read from the cache.